An overnight run of a plant's morning report happens unattended, and Claude for Manufacturing designs for that. The run poses no questions, flags its own gaps, and when repeated overwrites that production day's report instead of creating a duplicate. One limit applies: the host owns the trigger, not the plugin (see `../../shared/scheduling.md`), and Claude is therefore instructed never to say the report has been scheduled. The overnight chain is Chain 3, and the skill it runs for this report is `daily-production-report`.